**I'm writing types for our client. What object comes back when I retrieve a Managed Agents memory store on Amazon Bedrock?**

You get a `BetaManagedAgentsBedrockMemoryStore` object. That is the return type of the beta endpoint `GET /anthropic/v1/memory_stores/{memory_store_id}`, and it represents a `memory_store` on Amazon Bedrock, meaning a named container for agent memories. The type name itself signals the beta status and the Bedrock platform.

In the example 200 response, the object identifies its kind through the `type` field. Here is an excerpt:

```json
{
  "id": "memstore_01Wf3kQ8tZxB2mVr7HcJ4aNd",
  "name": "User Preferences",
  "type": "memory_store"
}
```